On a building renovation, site coordinator Tunde keeps hearing conflicting accounts. One person says the tile choice was settled, another is unsure who took over the electrical schedule, and nobody can say who last confirmed either point.

The `koalafix` skill, one of two skills in the KoalaFix plugin on the Claude marketplace, is aimed at this kind of gap. According to its listing on claude.com, the skill is the team's shared memory in KoalaFix. That memory holds four kinds of entry: facts, decisions, conventions and who is working on what. Each entry carries who checked it and when.

For Tunde, the tile choice would count as a decision and the electrical schedule as a record of who is working on what. The checker's name and the time of the check would sit with each one.